**A helper program on the same laptop**

Tomás, a lab technician who scripts on the side, has installed a tool server on his laptop and wants his Claude Agent SDK agent to use it. He assumed he would first have to host it somewhere and give it a web address, and he has been putting that off.

He doesn't need an address. The Claude Agent SDK supports stdio servers for the Model Context Protocol (MCP), the open standard that links agents to external tools. A stdio server is a local process that communicates through stdin and stdout, the standard input and output streams. It is the transport to use for an MCP server that you run on the same machine.

In practice, Tomás describes the server by the command that starts it and its arguments, in the `command` and `args` fields. The URL-based transports, HTTP and SSE, are meant for cloud-hosted servers and remote APIs.